The Questrade MCP server in the Claude marketplace, which connects Claude to a Questrade brokerage account, includes three tools each for watchlists, custom indexes and flows. The watchlist tools are `create_watchlist`, `edit_watchlist` and `get_watchlist`. Custom indexes have `create_custom_index`, `edit_custom_index` and `get_custom_index`. The flow tools are `create_flow`, `get_flow` and `get_flow_history`.